**Q: I use auto mode in Claude Code and used to get permission dialogs for risky `rm` commands and things ending in `&`. They've stopped. Are those commands unchecked now?**

They are still evaluated, but by the auto-mode classifier rather than by a dialog shown to you. Claude Code 2.1.218 (July 22, 2026) made two such changes. In auto mode, the dangerous-rm check, the background-`&` check and the suspicious-Windows-path check stopped opening permission dialogs, and the classifier adjudicated them instead. In plan mode with auto, Claude Code stopped prompting for Bash commands that the static analyzer can't prove read-only, and the classifier judged those too.